An always-ask permission policy on the apply tool is how the Claude for commerce merchant agent obtains human approval on Claude Managed Agents. What gets approved is a staged change, meaning a proposed write such as a price change or listing update. The other two runtimes of this open-source blueprint use different controls: a button in the merchant portal on the Messages API path, and a confirmation prompt in the console on the Claude Agent SDK path. Each control sits outside the conversation, because a chat message cannot approve a change.